**Mod errors on stderr, with one exception**

Stderr is the place to watch for a line naming your mod when Claude Code runs non-interactively as `claude -p` with `--plugin-dir`, in the default text output format. An empty stderr doesn't rule out every problem, though. A refusal coming from another mod goes to the debug log in this kind of run, so check both locations before concluding that Claude Code reported nothing about the mod.